**Seeing each eval round visually**

A developer tuning a Claude app against a fixed eval often wants more than a row of numbers per round. The claude-api skill's hill-climbing workflow (`/claude-api hillclimb`) covers this by producing a fresh HTML report after each round, next to the status table that records scores and costs. Regeneration means pointing a script at the directory that holds the run's files, `.claude/hillclimb/<flow>/`, where `<flow>` stands for the particular run. That script is called the report builder.